While a comic-shop agent enlarges a cover scan to read its issue number, a distributor's catalog finishes saving. The developer knows that close-up results never show the tab summary and assumes the file notice will be dropped too.

It will be delivered. In Claude's browser use tool (`browser_toolset_20260801`), the API renders two kinds of text from a `browser_state` block under separate rules. The Tab Context footer, which lists open tabs, is never added to a `zoom` result. Download lines, one for each download entry in `state_changes`, appear on every kind of member result, `zoom` and tab-management results included. So attach the `download_completed` entry to the `zoom` result itself.

The order is fixed: the result's text, a blank line, the download lines in the order of their entries, and then the footer on results that get one.